**Decision Guide: Which System Supplies the Revenue Total in a Business Pulse?**

The business-pulse skill in Anthropic's Small Business plugin can encounter revenue in four places: the accounting ledger, a payment processor, a storefront, and a POS (point-of-sale system). Its double-count rule tells Claude to choose one of them for the revenue figure and to say which. Adding them together inflates the number, sometimes by more than double, and the skill warns that an owner who notices this stops trusting the whole pulse. The choice follows a fixed order.

**One ledger is connected.** Use it. MYOB, NetSuite, QuickBooks, Xero, and Zoho Books are peers with no precedence among them, and whichever is connected is the system of record for cash, revenue, and accounts receivable (AR). The total then matches what the bookkeeper or controller sees.

**Two ledgers are connected.** Read both and total from one. Ask the owner which is the source of record, name it in the pulse's Appendix, and draw cash, revenue, and AR totals from it. The second ledger contributes only what it uniquely holds.

**No ledger is connected.** The processor is next in order.

**Neither a ledger nor a processor is connected.** The storefront supplies the total.

Systems ranked below the chosen one still have a role. They provide detail, such as channel splits, product splits, and settlement timing, but never totals. The skill's own example line shows a ledger supplying the month-to-date (MTD) total while a storefront supplies detail:

```
Revenue — AUD 43,200 MTD (source: Xero; Shopify used for product mix)
```